A typo slipped into the permissions that a music-licensing startup requested for its royalty-dispute agent: `ticket:read` where the vendor's MCP server expects `tickets:read`. The developer looks for a way to patch that one value.

No such edit exists for this kind of credential. The agent uses workload authorization grants in Claude Managed Agents, a request-only beta on the Claude API through which an agent calls an OAuth-protected MCP server as itself. The fields of a `wag` credential are immutable: `mcp_server_url`, the optional `scope`, and the optional `aud_tenant` are all fixed at creation. Changing any of them means replacing the credential, this time with the corrected `auth` object:

```json
{
  "type": "wag",
  "mcp_server_url": "https://mcp.example.com/mcp",
  "scope": "tickets:read"
}
```

Reading the MCP server's documentation first shows which optional fields to set, including whether `aud_tenant` is needed.